"My lookup ran. How do I lay out the history so Claude can reason about it?" asks a developer building a gift shop's reorder helper in Python.

For interleaved thinking, which is thinking between tool calls, the Messages API request carries three messages in order: the question, Claude's first response, and the tool's output.

```python
tool_use_id = "toolu_01D7FLrfh4GYq7yT1ULFeyMV"

messages = [
    {"role": "user",
     "content": "Will product MUG-7 sell out before a reorder lands?"},
    {"role": "assistant", "content": [
        {"type": "tool_use", "id": tool_use_id,
         "name": "get_record", "input": {"id": "MUG-7"}}]},
    {"role": "user", "content": [
        {"type": "tool_result", "tool_use_id": tool_use_id,
         "content": "stock: 140, sales by week: 20, 35, 61, "
                    "suppliers: SUP-2, SUP-5"}]},
]
```

The `tool_use_id` of the `tool_result` equals the `id` of the `tool_use` block. This list goes to `client.messages.create` with `model="claude-opus-5-6"`, `max_tokens=16000`, adaptive thinking and the `get_record` tool definition. The assistant message is Claude's response sent whole, including any thinking blocks.